Fixed reasoning budgets are no longer accepted by Sonnet 5+, Opus 4.7+, Fable 5/5.1/5.2 or Mythos 5/5.1/5.2. These models, among them Claude Sonnet 5.6, Claude Opus 5.6 and Claude Opus 5.5, use adaptive thinking, which lets Claude pick when and how much to reason internally. A Claude API request to one of them that still names a token budget fails with a 400. In Anthropic Go SDK code, the call to remove is `ThinkingConfigParamOfEnabled(budgetTokens)`:

```go
Thinking: anthropic.ThinkingConfigParamOfEnabled(budgetTokens), // 400 on these models
```